An Excel user who wants summaries of their conversations with Claude recorded inside the workbook has to opt in, since Claude for Excel does not write them by default. Asking Claude is enough, and the add-in's settings offer the same option. The choice is not limited to the file that was open at the time: it lives in the browser profile's local storage instead of the workbook, so all workbooks opened with that profile are covered. This Claude for M365 feature is called session logging.